**Q: Someone starts a chat annoyed and ends it equally annoyed or calmer. Does that count for or against our Claude support chatbot, and do we have to ask them?**

Under sentiment maintenance, it counts in the chatbot's favor, because the metric credits sentiment that is either maintained or improved. You measure it by running sentiment analysis tools at the beginning and the end of each conversation, with a goal of maintained or improved sentiment in 90 percent of interactions.

Asking the customer belongs to a separate metric, the customer satisfaction score (CSAT). It reflects how satisfied people are with their chatbot interaction and usually comes from post-interaction surveys. Aim for 4 out of 5 or higher. Both metrics help evaluate the business impact of using Claude for support.